Higher-effort operation on Claude Fable 5 often produces the model's most rigorous output, along with sophisticated reasoning and excellent verification behavior. Effort is the primary control for trading intelligence against latency and cost. The pitfall shows up on routine work, where a higher setting can lead the model to collect more context and deliberate longer than the task calls for.